Upgrading to a newer version of a Claude model is something the developer does by editing the request, for example replacing `claude-opus-4-6` with `claude-opus-4-8`. Waiting does not bring the update, because Anthropic alters neither the weights nor the configuration of an ID that already exists. Staying on the older version has its own timeline too, since deprecation and retirement are scheduled individually. The unit for both updates and retirement is the model ID, whether or not it contains a date.